**Recovering a file without rerunning the job**

A logistics team has Claude clean a large shipment spreadsheet with the code execution tool on the Claude API. The result was saved as `/tmp/cleaned.csv`, no file ID came back, and their workaround is to repeat the whole job.

Repeating it is unnecessary. The tool returns only files placed in `$OUTPUT_DIR`, the per-command output directory, but a file written to another path still exists in the sandboxed container. The team can reuse that container and ask Claude to copy the file over.

The first response has a top-level `container` object. Its `id` goes into the top-level `container` parameter of a follow-up request, which asks Claude to run a command like this:

```bash
cp /tmp/cleaned.csv "$OUTPUT_DIR/" && ls "$OUTPUT_DIR"
```

The Files API can then download the captured `file_id`. This needs a live container, since requests that reference an expired one return an error.